**Q: I'm new to running data agents. What does Anthropic actually record each time Claude Tag answers a data question in Slack?**

Anthropic's data team logs one structured event for every question Claude Tag handles, according to its August 13, 2026 article. The event includes three things. It records which skill files (markdown instruction files for Claude) were loaded and at what version. It notes whether the user reacted with 👍 or 👎 or replied with a correction. It also captures any open data quality warnings on the tables the agent touched. Those warnings are shown to the asker as well: they appear in the answer's footer, so a stale-data alert sits next to the number rather than staying invisible.